A root CLAUDE.md file is a markdown file at the root of a project that Claude Code loads at session start and keeps in context for the entire session. It can live in a shared repository, be saved locally for personal preferences specific to a project, or both. Claude Code reads it once and caches it, then clears the cache and re-reads it after compaction. Anthropic rates its context cost as high, since every line costs tokens whether relevant or not.